The finance lead at a travel startup notices that token counts rose after engineers let the booking assistant check flight times through the company's own functions. Customers' questions are no longer than before, so he goes looking for a surcharge.

The capability is tool use in the Claude API. According to the evaluation answers in the Claude Cookbook guide "Retrieval augmented generation" (July 2, 2024), tool use requests are priced on total input and output tokens, just like regular requests. The increase comes from additional tokens in four places:

- the tools parameter
- tool use content blocks
- tool result content blocks
- a special system prompt

These tokens are counted the same way as any others. His cost estimate should include all four items alongside the customer's question and Claude's reply.